**A quick trial before the all-staff email**

Mei, operations lead at a veterinary clinic group, has drafted an announcement that staff can now ask Claude about their work files. Setup is finished on paper, but nobody has tried it. She would rather find a problem herself than hear about it from sixty colleagues.

Claude's Microsoft 365 connector can be checked with a read test, which Mei can run or hand to a member:

1. Connect a work or school account.
2. Start a new conversation, select **+**, find **Microsoft 365** under **Connectors** or **Plugins**, and turn it on.
3. Ask Claude to find a document she knows is in SharePoint, such as the holiday rota.
4. Compare Claude's answer with SharePoint.

If the request fails on a Team or Enterprise plan, the next step is to check which Microsoft permissions the tenant has approved.